**Q: I'm new to Anthropic's sandbox tool, srt. If I allow a domain and its DNS points somewhere sneaky, which addresses will it refuse to connect to?**

Anthropic Sandbox Runtime (srt) runs a resolved-address check: before its proxy dials an allowed hostname directly, it resolves the name and drops any address in a denied set. The fixed part of that set is:

- loopback: `127.0.0.0/8`, `::1`
- unspecified: `0.0.0.0/8`, `::`
- link-local: `169.254.0.0/16`, `fe80::/10`
- multicast: `224.0.0.0/4`, `ff00::/8`
- broadcast
- cloud instance-metadata and platform endpoints that live outside link-local: `100.100.100.200`, `168.63.129.16`, `192.0.0.192`, `fd00:ec2::/32`, `fd20:ce::254`, `fd00:c1::a9fe:a9fe`, `fd00:42::42`

When no resolved address survives, the connection is refused like any other policy denial. The set also grows with the host's own interface addresses and with entries from your configuration.